**Console fields and gcloud flags side by side: creating a Cloud KMS key for Claude CMEK**

Anthropic's customer-managed encryption keys (CMEK) feature lets Claude use a symmetric key created in Google Cloud KMS. The key can be made in the Google Cloud console or with the gcloud CLI, and the choices line up as follows.

| Choice | Google Cloud console | gcloud CLI |
|---|---|---|
| Key ring | Open one or create one on the Key management page | `gcloud kms keyrings create`, skipped when reusing a ring |
| Protection | Protection level: HSM | `--protection-level=hsm` |
| Purpose | Symmetric encrypt/decrypt | `--purpose=encryption` |
| Label | **Additional settings**, then **Add label** | `--labels=anthropic-org-<ORGANIZATION_UUID>=true` |

The console form has two more selections: Key material is Generated key, and Algorithm is Google symmetric key.

On the command line, the ring and key come from these commands:

```bash
gcloud kms keyrings create <your-keyring-name> \
  --project=<your-project-id> \
  --location=<region>

gcloud kms keys create <your-key-name> \
  --project=<your-project-id> \
  --location=<region> \
  --keyring=<your-keyring-name> \
  --purpose=encryption \
  --protection-level=hsm \
  --labels=anthropic-org-<ORGANIZATION_UUID>=true
```

HSM is what Anthropic strongly recommends, though dropping `--protection-level=hsm` produces a software-protected key instead. Any Cloud KMS location is accepted for `<region>`; `us-east5` and `us-central1` give the lowest latency.

Whichever route you take, the organization label is mandatory. Its key is `anthropic-org-<ORGANIZATION_UUID>`, its value is `true`, and the UUID is your Anthropic organization ID written in lowercase. A key that existed before needs this label added before Claude can use it.